**Q: I assume an audit from the eval-audit-and-sweep skill lists every little flaw it can find and leaves the fixing to me?**

Neither part is what Claude is told to do. The skill's `audit.md`, in Anthropic's cwc-workshops GitHub repository, asks Claude to report only the handful of findings that matter most for your decision, since listing every minor deviation buries the important ones. Each finding should cite the actual file, function, task ID or transcript line. If part of the eval is in good shape, Claude should say so plainly instead of manufacturing a concern. For small code changes, such as pinning a seed, adding a status field, normalising a string before comparison or logging the usage block, it should offer to make the fix itself.